**Two teams who don't need the Managed Agents version**

A travel company has two projects. The first is a Claude Managed Agents concierge whose tools look up a gate number or a booking status almost instantly. The second is a trip planner whose developers wrote their own tool loop on the Messages API, and its fare searches are slow. Both teams wonder whether to let the model carry on while tools run.

Async tools in Claude Managed Agents, a beta feature on select models, lets an agent continue during tool calls. The concierge team can skip it: when all tool calls are short, a session without async tools is simpler. They leave `async_tools` out when creating sessions.

The trip planner team does have slow calls, but they run the loop themselves. For them, the right place to look is async tools on the Messages API, and the Managed Agents session setting is the wrong one.